A code-review service starts a throwaway container for every agent run. Its developer worries that the agent's notes on team conventions will vanish with each container, so she is drafting bind mounts to keep those folders on the host disk.

She can drop them. With Claude Managed Agents (beta, Claude API), this layout is the sandbox-per-session pattern on a self-hosted environment: each session gets its own sandbox. When the notes are in a memory store, the store holds the lasting copy of every memory. The worker downloads it into the sandbox and syncs the agent's changes back, so the memory directories don't need to be bind-mounted to the host.

What the sandbox image does need is a writable `/mnt/memory`. The image should not contain any store's own directory, such as `/mnt/memory/user-preferences`, because the worker fails the work item if that path already exists.